**`id`-based handling of a repeated remote session**

`id` identifies both sessions and messages in the Claude Compliance API (Claude Enterprise), and an `order_by=updated_at` poll of remote sessions depends on both uses. When a session `id` such as `cse_01WpQrStUvXyZaBcDeFgHjK6` comes back again:

1. Replace the stored entry with the latest one.
2. Request `GET /v1/compliance/apps/sessions/remote/{session_id}/messages` again, whether or not `updated_at` differs from your copy.
3. Merge the returned messages by their own `id`, such as `csev_01HjKmNpQrStUvWxYzAbCdE2`, so none is stored twice.